**Java: `build()` throws `IllegalStateException` on my Anthropic client since v3. I set `apiKey` and `authToken` like always.**

Version 3 of the Anthropic Java SDK (API version `2026-10-21`) allows at most one credential per builder: `apiKey`, `authToken` or `configurationProvider`. The rule covers the `AnthropicOkHttpClient`, `AnthropicOkHttpClientAsync` and `AnthropicBackend` builders. When two are set on the same builder, `build()` throws an `IllegalStateException` whose message names them. In v2, your key and token were both sent.

Remove one of the calls:

```java
AnthropicClient client = AnthropicOkHttpClient.builder()
    .apiKey(apiKey)
    .build();
```

A `null` value or an empty `Optional` isn't counted as a credential, so it doesn't trigger the exception alongside a real one.